"Should the swap go on the turn that shrinks the history, or the one after?" asks an engineer whose museum-cataloguing agent needs a new tool and more reasoning late in each job.

The one after. Compaction on the Claude API replaces older context with a summary, and the share of prompt tokens served as cache reads shows how well prompt caching survives a change. In Anthropic's August 2026 triage-agent test on Claude Sonnet 5 with the 5-minute cache, an effort switch plus one added tool gave these shares:

- No changes: 91%
- Changes on the first request after compaction: 91%
- Changes on the request that triggered compaction: 86%
- Changes mid-session: 85%

On the triggering request, the summarization pass wrote the 81,000-token context to the cache instead of reading it, costing $0.21 USD against $0.04 USD.